Only four times a year does chief of staff Oleander prepare the board deck, so he never thought it worth saving a method. Yet each time he loses a morning collecting files and explaining to Claude how they fit together.

Even occasional work justifies a Claude skill when setup means assembling multiple files, tools or requirements. A skill packages everything once and keeps it available whenever the situation arises. A board presentation skill pulls financial data, operational metrics and strategic updates into quarterly reviews. Similarly, a product launch skill follows a messaging framework and creates tasks in a project tracker, and a market analysis skill combines research frameworks with competitive benchmarks.

Oleander describes the deck task to Claude and asks it to create the skill. On Team and Enterprise plans, an organization Owner controls Skills and the required Code execution and file creation setting.